Otávio runs a bicycle parts business with a physical shop and an online store. He has never programmed and has no developer on staff, yet he wants to ask questions about his operations and have routine tasks handled without building anything himself.

Bling MCP, a plugin in the Claude marketplace, is presented for this kind of need. According to its listing, it connects a Bling ERP account to Claude, the ERP being the business system that holds his orders, stock, invoices and finances. Once connected, the listing says, a user can query, manage and automate retail and online operations in natural language, "without writing a single line of code."

In practice, Otávio adds the plugin with "Add to Claude," signs in through OAuth, and writes his requests in ordinary sentences, such as asking which sales orders are still open or what his stock balances are.